When a workspace's human review or External Storage has to be set from a tool with no support for access tokens, two conditions must both hold in the Claude Console organization. First, an admin has enabled the API key exception, because by default no API key may perform sensitive Admin API actions, and enabling it extends that power to leaked keys. Second, the key is linked to a user or a service account, which rules out a Console Admin API key. What fits is a personal key or service account key scoped to the organization. Tools that can send an `org:admin` access token should do so instead.